Rafael is sketching an agent for an insurance claims team. It must find similar past claims, match exact policy numbers, blend both kinds of result, and follow links between accounts. He assumed that meant four separate systems.

The Claude Cookbook recipe "Fraud Review Agent with MongoDB Atlas and Claude Managed Agents" covers all four needs with one MongoDB engine, through four plain Python functions that build aggregation pipelines:

- `build_vector_pipeline` does vector search with `$vectorSearch`.
- `build_lexical_pipeline` does full-text search with `$search`.
- `build_rank_fusion_pipeline` does hybrid search with `$rankFusion`, which merges the two result lists by reciprocal rank fusion.
- `build_graph_pipeline` does graph traversal with `$graphLookup`.

One version condition applies: `$rankFusion` needs MongoDB 8.0 or later. Rafael can expose whichever patterns he needs as custom tools on his Claude Managed Agent, with his application running the pipelines through `pymongo`.